While writing the setup script for a bot that keeps a language-flashcard app's code tidy, a developer hunts for the spot in the agent definition where GitHub's tool credentials belong. In Claude Managed Agents, the GitHub MCP server is declared at agent creation without auth. In the TypeScript SDK:

```ts
const agent = await client.beta.agents.create({
  name: 'GitHub Agent',
  model: 'claude-opus-5-6',
  mcp_servers: [
    { type: 'url', name: 'github', url: 'https://api.githubcopilot.com/mcp/' },
  ],
  tools: [
    {
      type: 'agent_toolset_20260401',
      default_config: { enabled: true, permission_policy: { type: 'auto' } },
      configs: [
        { name: 'web_fetch', enabled: false },
        { name: 'web_search', enabled: false },
      ],
    },
    { type: 'mcp_toolset', mcp_server_name: 'github' },
  ],
});
```

The `mcp_toolset` entry refers to the server by its name, `github`, and the `configs` entries switch off web fetch and search. The OAuth credential arrives later, in a vault listed in `vault_ids` when a session starts.